# Five mistaken beliefs about Compliance API deletes

Each belief below concerns the delete endpoints that Claude Enterprise organizations call with a Compliance Access Key holding `delete:compliance_user_data`. A successful delete is permanent, yet it does not always remove all related content.

**"Delete file erases every copy of an upload."** If the file went into a chat with code execution on, the chat holds a separate copy for running code, and Delete file does not touch it. That copy goes only when each chat using the file is deleted.

**"At least the cloud copy goes with it."** A chat's session in the cloud can hold its own copy of the file, and Delete file leaves that one as well. Deleting the chat removes the sessions started for it. Sessions launched by those sessions are outside its reach.

**"Code artifacts belong to the chat, so they disappear with it."** They persist, whether Claude created them in the chat or a user created them by sharing content from it. Delete code artifact is the endpoint that removes them.

**"Deleting a classic project ends its scheduled work."** A classic project is one that bundles chats. Its Cowork scheduled tasks remain after Delete project, and the Compliance API offers no endpoint for deleting them. Only a step outside the API is available: the user who owns the task can delete it in claude.ai.

**"Leftover files can be found later."** No endpoint lists remaining files by chat after the chat is deleted. To remove files Claude gave a user, call Get chat messages while the chat still exists and record each `claude_file_` ID in `generated_files` and in `files` on assistant messages. Those IDs are not returned afterward, and the list might miss some files that remain.